**Network access, network secrets, and setup scripts for project threads**

Network access, network secrets, and setup scripts are parts of the cloud environment that cloud threads in a Claude Code project start in. They govern which domains threads reach, which secrets are added to their requests, and what gets installed before Claude starts. Change the environment rather than the project when threads need an internal API, a private package registry, or a token your machine normally holds. Projects are in public beta on Pro, Max, Ultra, Team, and Enterprise plans.